During code review, Fatima notices that a teammate builds URLs by string concatenation to read and edit entries under /v1/organizations/federation_rules in Anthropic's API. One typo in the path has already cost them an afternoon.

She suggests `client.organization.federation.rules` from the Anthropic Python SDK, the resource that manages federation rules and knows the paths itself. A new rule comes from `create(**params)`, which is POST /v1/organizations/federation_rules. One rule is read with `retrieve(federation_rule_id)`, which is GET /v1/organizations/federation_rules/{federation_rule_id}. An edit uses `update(federation_rule_id, **params)`, a POST to that ID path. These three return a `FederationRule`.

```python
# client is the SDK client; the params dicts hold request parameters
rules = client.organization.federation.rules
rule = rules.create(**create_params)
rule = rules.retrieve(federation_rule_id)
rule = rules.update(federation_rule_id, **update_params)
page = rules.list(**list_params)
```

The last line sends GET /v1/organizations/federation_rules and returns `SyncPageCursor[FederationRule]`.